**From goal to policy key in Claude Approvals**

Each goal for a GitHub approval policy maps to one key in Claude Approvals, which is in public beta on Team and Enterprise plans. To start unenforced, in observe mode, write `mode: observe`. To record a rule's reason, use `purpose`. To match every file, set `paths` to `"**"`. To ask for two people, with the author allowed as one, write `seats: 2`. To keep Claude from approving, use `claude: comments`. To retain automatic Code Reviews, list `claude/code_review` under `advisory`.

```yaml
# .claude/approvals.yml
version: 1
mode: observe
rules:
  - purpose: "A change takes two people, and Claude doesn't approve."
    paths: ["**"]
    verdict: { claude: comments, seats: 2 }
    advisory: [claude/code_review]
```